**Q: I already connected this MCP server and I trust its tools. Can my host just follow the skills it serves as if they were system instructions?**

No. SEP-2640, the MCP Skills Extension (created 2026-04-23, status Final), covers Agent Skills served over the Model Context Protocol, meaning directories of workflow instructions built around a `SKILL.md` file. It says hosts MUST treat that content as untrusted model input and apply the prompt-injection defenses they use for any other text a server provides. Having the server connected does not make its skills authoritative. Hosts also MUST NOT rank skill resources above other context: the proposal treats skills as data, not directives. Whether a skill gets loaded in the first place is governed by explicit user policy.